**Q: My Claude Code plugin already has `hooks/hooks.json`, `.mcp.json` and `.lsp.json`. If I declare more in `plugin.json`, what forms work, and do the existing files still load?**

They still load. `hooks` loads together with `hooks/hooks.json`, `mcpServers` with `.mcp.json`, and `lspServers` with `.lsp.json`. Each of the three keys accepts a path to a `.json` file, an inline config object, or an array of either form. `mcpServers` additionally takes `.mcpb` or `.dxt` bundles.

Inline configs for MCP (Model Context Protocol) and LSP servers are keyed by server name. Watch for duplicate MCP names: the server declared later replaces the earlier one.

```json
{
  "name": "deploy-tools",
  "hooks": "./config/extra-hooks.json",
  "mcpServers": {
    "deploy-api": {
      "command": "node",
      "args": ["${CLAUDE_PLUGIN_ROOT}/server.js"]
    }
  }
}
```